**Rewriting the prompt versus changing a setting**

Faced with superficial reasoning on a complicated problem, a developer might start adding instructions to the prompt. With Claude Sonnet 5, the preferred move is to check the effort level and lift it to `high` or `xhigh`. The reason lies in how closely Claude Sonnet 5 adheres to the effort parameter, particularly near the bottom. At `low` and `medium` it confines itself to the stated request, a behavior that keeps responses fast and inexpensive.